**Q: We're only shipping to a text channel, with no cards or chips. So I should strip out the presentation tools when scaffolding with commerce-builder?**

A: Keep them. Under `/scaffold-commerce-agent`, a command of the commerce-builder plugin in anthropics/commerce-agents, a surface that cannot render UI components still keeps the presentation tools, which are the tools that produce a payload for a component such as a card. The surface formats each payload as text instead. That includes `present_suggestions`, which a UI renders as chips on the composer and a text-only surface turns into text like any other payload. The plugin's commerce-ui-tools skill covers these tools.